**Where do secrets for a Managed Agents session live?**

When a developer building on Claude Managed Agents wants Anthropic to manage secrets for them, the resource for the job is called a vault. Each separate secret placed in it is called a credential. A static bearer token for an MCP server, for instance, is stored as a credential, and the vault is what holds it. Managed Agents is in beta, so vault requests carry the header `anthropic-beta: managed-agents-2026-04-01`.